# Walkthrough from the Owner's seat: adding a tunneled MCP connector in claude.ai

Dana holds the Primary Owner role in a Claude Enterprise organization. An engineer has routed a `crm` MCP server through the company's MCP tunnel and asks her to add its custom connector.

Before the work began, the two had looked at the tunnel's page in claude.ai. It carried no **Beta** badge and no **Beta token**, and it did have a **Connect tokens** section. A badge, a beta token, or a missing section would have marked a research preview tunnel and sent them to read about upgrading from research preview first.

The engineer's message holds three items: the connector URL `https://crm.abc123.tunnel.anthropic.com/mcp`, the authentication settings to choose, and an OAuth client ID. It adds one note. The OAuth authorization server sits inside the network, it has a route on the tunnel, and split metadata is published. The engineer verified that `authorization_servers` in the CRM server's `/.well-known/oauth-protected-resource` names that route's hostname. Without that entry, sign-in can fail and the document would need an edit. Without split metadata, Dana would be setting the **Tunnel OAuth configuration** and skipping the steps below.

Dana opens **Organization settings > Connectors**. The button may read **Add** or **Add connector**; she clicks it and selects the custom connector option. The dialog asks for a type, so she chooses **Web**. She pastes the URL, checks the name, and selects the authentication settings from the message. **Tunnel OAuth configuration** stays off, and she clicks **Add**.

To confirm that the `crm` route works, they test the tunnel with a tool call.